Without an SDK, nothing fetches the next page of a Claude Admin API list on the caller's behalf. A developer who requests an Anthropic organization's members over plain HTTP receives one page per request, and an organization whose members fill several pages is only partly covered by the first response. To continue past a request such as `GET /v1/organizations/users?limit=10`, the caller uses the Admin API's cursor pagination and sends another request for each later page.